**Questions and answers: the tools and permissions of the Zoho Analytics MCP connector**

*Where is the connector listed?*

It appears in the Claude marketplace under the name Zoho Analytics Cloud. The address is claude.com/marketplace/plugins/zohoanalytics.

*What is it for?*

The listing presents the Zoho Analytics MCP Server as a way for AI assistants to query and analyze business data using natural language, meaning everyday wording. It also refers to the Zoho Analytics MCP connector, which it says enables assistants to interact with business data and analytics.

*How many tools does the listing name?*

Four tools appear under the listing's "Tools" heading, and each name begins with the prefix `ZohoMCP_`:

- `ZohoMCP_executeTool`
- `ZohoMCP_getFeatures`
- `ZohoMCP_getSchema`
- `ZohoMCP_listTools`

After the prefix, the names read `executeTool`, `getFeatures`, `getSchema` and `listTools`, in that order.

*Does the connector only query data?*

The listing credits it with more than that. It gives three actions: the connector can query, analyze and manage data and analytics resources.

*Is there a condition on those actions?*

Yes. The listing's sentence begins "With the required permissions," and that condition covers all three actions. An accurate summary of the connector's ability to query, analyze or manage resources includes the point that the required permissions must be in place.